**Xvfb (X Virtual Framebuffer) as the usual starting point**

Xvfb is the technology typically set up in the first step of implementing Claude Platform's computer use tool (`computer_toolset_20260801`). That step gives Claude a display to interact with. Xvfb is common but not mandatory: a similar technology works, and you can connect to a display that already exists instead of creating a virtual one. Action handlers, tool-call processing and the agent loop are the steps that follow.